OpenJDK 21 supplies Java in the cloud sandboxes of Claude Managed Agents (beta), which are isolated Linux containers on Anthropic-managed infrastructure, and Maven and Gradle come with it. PHP is installed at version 8.3 together with Composer. Python work has three package managers available: pip, uv and Poetry. All of this is pre-installed in `cloud` environments, while a self-hosted sandbox contains only what its worker provides.